An analyst opens TRES Finance on Monday morning and suspects that the weekend's activity on her company's wallets has not been pulled in yet. The wallets were set up in TRES Finance months ago, so all she wants is fresh data from the chain.

TRES Finance calls on-chain data collection a "Commit," and the TRES Finance Plugin for Claude Code has a skill that triggers one: `tres-data-collection-commit`. It is meant for requests such as collecting data, pulling balances or syncing wallets, so asking Claude Code to sync her wallets fits its purpose. One condition applies. The skill triggers collection for wallets that have already been onboarded in TRES Finance. Hers meet that condition, whereas a wallet not yet onboarded falls outside what the skill is described as handling.